**Three fields of a `tool_result` block (Claude API)**

`tool_result` is the block type that returns a tool's output to Claude during an agentic loop. Its `"type"` is `"tool_result"`. Its `"tool_use_id"` repeats the `id` of the `tool_use` block, meaning the tool request, that it answers. Its `"content"` holds the output. Anthropic's Python tutorial turns a dict result into a string with `json.dumps(result)` before placing it there.

```python
{
    "type": "tool_result",
    "tool_use_id": tool_use.id,
    "content": json.dumps(result),
}
```